**Q: I've heard self-hosted Claude Code can grow and shrink its capacity with the workload. Is that true?**

It is, in on-demand mode. Claude Code self-hosted environments, announced by Anthropic in public beta on August 6, 2026, execute sessions through runners, which are processes that pick up sessions and start a Claude Code process for each. In on-demand mode, an orchestrator watches for queued sessions, starts a runner as sessions arrive, and stops runners when work finishes, so capacity tracks demand. The organization's own team is responsible for running that orchestrator. The other mode, fixed, keeps a set number of runners running and distributes sessions across them.